When someone is looking for a reservation, filling a grocery cart or trying to identify a flight, the Claude apps can suggest an app suited to that task. According to Anthropic, the suggestion draws on the preferences the person has stated, their context and the ongoing conversation. This behavior arrived with the connector expansion of April 23, 2026, which Anthropic described under the heading "Connectors dynamically show up in conversations."